**Where a Claude Code mod is allowed to write state**

A mod that needs to change a `$.state` value has a few valid places to do it: a button's `onPress` callback, a text field's `onSubmit` callback, or a hook for another event, such as `session.start`. The place that is ruled out is the body of the drawing hook itself, which has read access only. That hook is `ui.render`. Here a JavaScript `session.start` hook writes a value defined with `atom`:

```javascript
const count = atom({ plugin: 'hello-tabs', key: 'count' }, 0)

on('session.start', async ($, e, next) => {
  await update($, count, () => 0)
  return next(e)
})
```